Separate production and staging environments, each with its own API keys, projects, members, and billing, can still run on one shared setup for identity, SSO (single sign-on), and SCIM. One customer gets this arrangement by holding several claude.ai and Claude Console organizations and linking them under a common parent. That top-level entity is the Claude Enterprise parent organization, which supports many linked organizations.